**Checking how a slash command handles blank or oddly punctuated input**

To see whether a Claude Code slash command copes with input beyond the ordinary case, pass it one empty string (`/cmd ""`) and then two (`/cmd '' ''`), where `/cmd` is a placeholder for your command's name. Follow with special characters: spaces, dashes, underscores, slashes, and nested quotes like this:

```bash
> /cmd 'arg with "quotes"'
```

These checks come from the edge case testing advice in the testing-strategies reference of the command-development skill, part of the plugin-dev plugin in anthropics/claude-plugins-official on GitHub.